`Local session not found.`, a 404 from the Claude Compliance API, has no transient form. Local sessions, which run on users' machines, have no provisioning (`pending`) state to wait out. Remote sessions, which run in the cloud, differ: one whose status is `pending` returns 404 until it starts.